**Why does my browser toolset fail at construction after I turn on JavaScript execution?**

*I subclassed the browser toolset class in the Anthropic Python SDK, enabled the script member in `configs`, and now the object won't even build. Nothing has called the API yet.*

You most likely left out the `confirm` callable. In the browser toolset of the Python and TypeScript SDKs (beta), which connects Claude's browser use tool to your own browser driver, two members start disabled: `javascript_exec` and `file_upload`. A member is one action Claude can call. Switch on either of them with no `confirm`, and the constructor raises a configuration error.

`confirm` is a function you write that decides whether a call runs. Pass it through the `confirm` option, next to `configs`, when you construct the driver. The requirement is identical in both languages and applies to each of the two members on its own.